**Q: Total beginner here. I want to follow Anthropic's guide to building a first MCP server for Claude in JavaScript, but I'm staring at an empty terminal. How do I set up the project folder?**

Run these four commands in order:

```bash
mkdir mcp-quickstart
cd mcp-quickstart
npm init -y
npm pkg set type=module
```

The first two create a folder named `mcp-quickstart` and move you into it, and every later command in the quickstart runs from there. `npm init -y` creates a default `package.json`. `npm pkg set type=module` then sets `"type": "module"` in that file, so Node.js treats the project's files as ES modules. You need Node.js 18 or later, which includes npm. With the folder ready, the next step is installing the MCP TypeScript SDK and `zod`.